**The `check-mail` command and the server log in self-hosted Managed Agents**

`check-mail` is a command for a self-hosted Claude Managed Agents server that displays the settings errors related to mail. It is a second place to see them: the server log shows the mail messages too, along with the other settings errors for risk detection, such as those about `console.url` or a key written twice in the settings file. Once the offending setting is corrected, restart the server.